**Letting members pass their own plugins to colleagues**

A member of a Claude Team or Enterprise organization who builds a plugin or skill can give it to chosen colleagues directly, without going through an Owner, provided the organization allows it. Enterprise members with custom roles additionally need a role that has Share skills and plugins with org members. The organization-level control has two names. On the Policy tab of Plugins & skills in Organization settings it is Skill sharing, and where Policy appears as a separate page it is Members can share plugins with each other.